**Q: My understanding is that the statutes `/research-start` lists still have to be checked before I cite them. Right?**

That's right. `/research-start` is the command in the legal-clinic plugin (from Anthropic's claude-for-legal repository) that builds a research roadmap of statutes to check, case law areas and search terms. The plugin's student onboarding skill, `/ramp`, describes what that command returns as "leads, not authorities," and for that reason it teaches students to verify every citation before it goes into anything. An earlier `/ramp` exercise rehearses the habit: the student picks one statute from a practice roadmap and explains how to verify that it is current and applies to the case.